An admin of the cloud account is a prerequisite for linking that account in Anthropic's Verification Portal, because this person runs a short setup in the cloud. The title depends on the provider. AWS calls for an account admin, Google Cloud calls for a project owner, and Azure calls for a directory admin and subscription owner.